**The memory-management skill**

`memory-management` is the skill that implements workplace memory in Anthropic's productivity plugin, found in the knowledge-work-plugins repository. The system has two tiers. `CLAUDE.md` serves as working memory, and a `memory/` directory provides deep storage. The plugin's README describes the purpose of this memory as teaching Claude the user's shorthand, people, projects and terminology.